Four hours is the typical refresh window, and 24 hours is the longest that a refresh can take, by Anthropic's account. Recent activity may therefore be missing for a time from a report of token usage and cost. These timings apply to data in the Usage and Cost Analytics API, which Anthropic released in beta on October 29, 2026, for Claude Console and Claude Enterprise organizations.